# Scenario: moving a cluster to the script's controller version

An operator hosts self-hosted Claude Managed Agents sandboxes on a non-GKE Kubernetes cluster. Its Agent Sandbox controller, which creates the sandbox pods, was installed with `kubectl apply`. The operator wants the version that `install-agent-sandbox.sh` installs.

The work begins with reading. She sets the target version's ClusterRoles and bindings beside those she runs now and compares them. In the release notes she looks for changes to `SandboxTemplate`, `SandboxClaim`, `Sandbox` and the network policy that the controller manages. That last item matters because the `cma-sandboxes` Helm chart disables the controller's policy and ships a replacement. Should a release cease to honour `networkPolicyManagement: Unmanaged`, what a sandbox can reach would change.

She then asks whether the script's `--replace` flag is the right tool. It suits controllers installed by the script or by `kubectl apply`, so it fits here, and it can also finish a first run that stopped part way. Had Helm or another tool managed the controller, she would have had to use that tool alone.

Because `--replace` installs blindly, even over a newer release or next to a controller in a different namespace, she inspects the cluster first:

```sh
kubectl --context CONTEXT get deployments --all-namespaces
```

She also dry-runs the manifest on the server, ready to abandon `--replace` if any object is refused, and verifies that the manifest still serves each API version other applications use.

The first upgrade goes to a cluster serving no sessions. There she runs the `preflight` checks and then one session.